Legacy ZDR, Anthropic's legacy zero data retention arrangement, is opt-in for Claude in Microsoft Foundry. It stays off unless Anthropic has enabled it for the Azure subscription in question. Both hosting options, Hosted on Azure and Hosted on Anthropic, allow it. Availability is limited to eligible customers, who must request it, and the request is subject to Anthropic's approval.